**Resuming customer billing after a Linked billing app was deleted**

Customer links, the client ID and customers' monthly spend caps are all left behind when a Linked billing app is deleted in the Claude Console. To offer the feature (Claude Platform OAuth, beta) once more, the developer creates another app and has every customer link it. That app's status is **Testing** at first, so linking is limited to its test users until it goes live, and it comes with a different client ID.